**I'm about to point Claude Code at a sensitive repository for the first time. What precautions should I take?**

Start with review: look over all suggested changes before you approve them. Next, give the repository its own project-specific permission settings, which is the recommended practice for sensitive repositories. Audit those settings regularly by running this command in Claude Code:

```
/permissions
```

If you want additional isolation, run the whole Claude Code (local mode) process inside the sandbox runtime or inside a dev container (a development container). Either option contains the entire process, which goes beyond the sandboxed Bash tool that isolates Bash commands.